Halting a background multi-agent program in Claude Managed Agents (beta) goes through the agent: you ask it to stop the workflow run, which is the execution of the program it wrote. The same request handles a run that began without your approval. To know what you would be stopping, read the name, description, and phases reported when the run starts, which arrive on the session's event stream in `workflow_run.created`.